Something odd happened to the setlist-preferences file that a band-booking assistant maintains for one venue. The developer doesn't yet need the wording; he wants a quick rundown of everything that has happened to this single file, in order.

The file is a memory in a Claude Managed Agents memory store, a public beta feature that persists text documents across sessions. Each mutation leaves an immutable memory version, and filtering the version list by `memory_id` restricts it to one memory. The Python SDK needs two lines:

```python
for v in client.beta.memory_stores.memory_versions.list(store.id, memory_id=mem.id):
    print(f"{v.id}: {v.operation}")
```

The store ID is the first argument. Each printed line pairs a `memver_...` ID with `created`, `modified` or `deleted`, and the newest version comes first. This default listing holds metadata without the text. If `client.beta.memory_stores` is missing, upgrading to the latest SDK release adds it.